# How to Troubleshoot OAuth with an MCP Server in Claude Code

When a Claude Code plugin uses a Model Context Protocol (MCP) server protected by OAuth, three problems come up in the authentication reference of the plugin-dev toolkit's mcp-integration skill. Each has its own remedy.

## An authentication loop

1. Clear the cached tokens by signing out and signing in again. This works because, according to the reference, Claude Code clears stored OAuth tokens on sign-out.
2. Check the OAuth redirect URLs.
3. Verify the OAuth configuration on the server.

The plugin itself cannot inspect the tokens during this process. Claude Code keeps them encrypted at rest and does not make them accessible to plugins.

## A missing scope

A scope is a permission granted through OAuth. The MCP server decides which scopes are required, and the user sees them during the consent flow. If new scopes are needed, the user may have to re-authorize. The server's documentation shows which scopes it requires, and the reference also advises plugin authors to list them in the plugin's README, as in its sample:

```markdown
## Authentication

This plugin requires the following Asana permissions:
- Read tasks and projects
- Create and update tasks
- Access workspace data
```

## An expired token

Claude Code refreshes tokens automatically when they expire. Should that refresh fail, it prompts the user to authenticate again.